Finding time for AI exploration across a company starts with leaders, according to Seth Hain of Epic. In a Q&A with Anthropic, he said leaders should spend time with the tools every day, gain a sense of where things are developing, and then extend time to their employees to explore. His example was a four-hour Friday afternoon gathering of many Epic development leads, devoted wholly to trying AI so they would have an "aha moment" and a base for further iteration.